Symmetry misleads the developer of a hardware store's how-to guide generator. The PHP code submits its bulk requests to Claude with the key `custom_id`, so the developer writes `$entry->custom_id` in the import loop and cannot get the guide's label back.

The two sides differ in the Claude PHP SDK's Message Batches API. A request accepts its ID key as either `customID` or `custom_id`, while the property on a result entry is `customID` in both cases:

```php
$batch = $client->messages->batches->create(requests: [
    ['custom_id' => 'guide-tiling', 'params' => [...]],
]);
// Poll retrieve($batch->id) until processingStatus === 'ended'.
foreach ($client->messages->batches->resultsStream($batch->id) as $entry) {
    echo $entry->customID, "\n";
}
```

The submitting code can stay as it is, and only the read changes. If the team unifies the spelling, `customID` works on both sides. The near miss `customId` should be avoided as a request key, since it goes out as written.